IT and security teams that want Claude data to reach their existing security and compliance tools have over 100 tools to choose from. Anthropic announced this count in the Claude changelog, saying that teams on Claude Enterprise and on the Claude Platform can now send Claude data to those tools. The feature behind these connections is the Claude Compliance API.